**The original conversation doesn't know what its duplicate found**

Dmitri duplicated his Claude Code conversation so the copy could investigate a memory leak. An hour later he asks the original about the findings, and it has none.

This is how `/fork` behaves. The command copies the current conversation into a new background session, and from that point the two conversations are independent: nothing the copy does enters the original on its own. To read the findings, Dmitri opens agent view, the research preview screen started with `claude agents`, and selects the copy's row, or he runs `claude attach <id>` with the session ID from the fork confirmation.

In sessions where cross-session messaging is enabled, either session's Claude can explicitly message the other, so the findings can travel as a deliberate message.